**Q: If I start brand discovery in the Brand Voice plugin, it's supposed to explain itself and wait for my go-ahead before searching, right?**

Right. The plugin's discover-brand skill tells Claude to orient the user first by briefly describing four stages: Search (look through connected platforms for brand-related materials), Analyze (categorize and rank the finds and produce a discovery report), Generate guidelines (build a brand voice guideline document after the report has been reviewed) and Save. The orientation message also notes that the search usually takes a few minutes, depending on how many platforms are connected. Claude is then instructed to wait for the user's confirmation before proceeding, and to answer any questions about the process first.